Claude Opus 5.6 on Microsoft Foundry comes in one hosting option only, Hosted on Anthropic. Claude Sonnet 5.6 is offered on Foundry in both options, Hosted on Anthropic and Hosted on Azure. The hosting option affects features too: Foundry's Hosted on Azure option has only the basic `web_search_20250305` and `web_fetch_20250910` versions of the server-side web search and web fetch tools.